/close-month is the Claude for Small Business plugin's skill for month-end reconciliation. Its first step has Claude compare what the accounting system recorded with what the payments system recorded, for example QuickBooks transactions against PayPal settlements. Claude matches entries by amount and date, then lists whatever doesn't line up. That list covers problems such as missed settlements, missed deposits and fee mismatches.